On a ski resort operator's usage screen, a column titled "Chats" shows 37 for the lift-maintenance project, yet nobody can find 37 chats belonging to it. The screen reads `chats_count` from the Claude Compliance API for the operator's Claude Enterprise organization.

The meaning of that number depends on the kind of project. A classic project bundles chats. A project in the new projects experience is one ongoing conversation in which Claude coordinates related work and starts a thread for each task, and it holds remote sessions instead of chats. For that kind, `chats_count` counts sessions, up to 5,000.

The screen should read `is_coordinated` and label the figure "Sessions" when it is `true`. A value of 5,000 on such a project is the limit of the count, so the real total may be higher.